# How to Compute a Free Baseline from Logged `usage` Objects

An application that logs the `usage` object from its Claude API responses can get a baseline cost per task without spending anything.

1. **Separate the traffic classes.** A traffic class is a distinct workload, such as an interactive path or a nightly job. Two of them can share an API key and still be different workloads. Build one baseline for each, since a cost per task blended across classes means nothing.
2. **Group by task.** Collect the `usage` objects of all requests that belong to one task. The roll-up unit is the task, not the request.
3. **Sum four token counts separately.** These are regular input, cache writes, cache reads and output. Each has its own rate.
4. **Price each count** with the structure below, then add the four amounts.

| Token count | Rate |
|---|---|
| Regular input | Input rate |
| Cache write, 5-minute duration | 1.25x input |
| Cache write, 1-hour duration | 2x input |
| Cache read | A fraction of base input that differs by model |
| Output | Output rate |

Take the actual rates and multipliers from the pricing page at the time of the calculation, not from memory. Cache reads need particular care, because no one figure applies to every model.

There is a second free route. Usage and cost reports can provide the dollars directly. They do not say how many tasks those dollars paid for, so the per-task denominator has to come from the project's owner or from the application's logs.